**Q: A security reviewer flagged `allow_package_managers: true` in our agent's environment. What's the concern?**

The concern is how much it opens. In a `limited` Claude Managed Agents (beta) cloud environment, `allow_package_managers` gives sandbox code access to the package manager hosts, and those include every repository and path on `github.com`, `gitlab.com`, and `bitbucket.org`. Anyone can publish content on those sites, and code in the sandbox can upload files to them. A prompt injection could use any reachable host to copy files out.

The recommended value is `false`, unless the environment's `packages` setting lists packages, which requires `true`. Check that setting before you change anything. In Java and PHP the option is `allowPackageManagers`, and in C# and Go it is `AllowPackageManagers`.